A field-service app sends Claude a long system prompt, every tool definition and an entire equipment manual with each technician's question, and replies are slow to begin. Uncached input tokens on the Claude API add to time to first token, and there are three ways to give the model less to read.

The first is to trim: remove the parts of the prompt that the task doesn't use. The second is to defer: tool search holds tool definitions out of context until the model loads them, and skills do likewise for instructions. The third is to make access efficient: a tool can return the one manual page that a repair needs, leaving the rest outside the context. Any of the three can add a call or tokens elsewhere, so the developer should let an eval on real repair questions decide which stay.